Which level should a summarization route use now that the app has adopted a different Claude model? Measurement answers that question: keep the prompt fixed, send it through the Claude API at every effort level that the model supports, and record tokens and seconds for each call. This procedure is called an effort sweep, after the effort setting that determines Claude's token spend per response. It fits both the adoption of a model and later tuning of an individual route.